**Our router decides whether each Claude request goes to batch processing or is sent directly. What rule should it use for async tools?**

Keep two kinds of request out of batches: any request that has the wait tool, and any request in which a `tool_result` block has a `status` field. Batch processing doesn't support async tools, so send those Messages API requests outside a batch.

The failure also looks different there. Other async tool problems in the Messages API come back as a 400 error, but inside a batch such a request ends with an `errored` result instead. If one slips past your router, you will find it among the batch's results and not in your 400 handling.